**Q: I'm setting up access for Claude Models on Google Cloud (Anthropic managed). I figured I'd attach the IAM role to each workspace, since that's where my resources are. Is that how it works?**

The place where you grant a role differs from the place where a permission is checked. You grant IAM roles on the Google Cloud project. Permissions from the `claude.googleapis.com` service are then checked on either a workspace or the Anthropic organization.

That split shows up in the predefined roles. `roles/claude.viewer` and `roles/claude.user` contain permissions on workspace resources, such as `files.get` or `messages.create`. `roles/claude.admin` adds the permissions checked on your Anthropic organization, such as `usageAnalytics.list`. Whichever of the three a teammate needs, make the grant on the Google Cloud project.